**Q: What does "silent failure" mean for a connector, and why is it a problem? If it breaks, I'd notice, wouldn't I?**

Not necessarily. The build-connector skill in Anthropic's Small Business plugin lists silent failure as a gotcha: a connector stops working without saying so, and the result is confidently wrong output. Its example is a morning brief that shows no open work orders, which the owner believes. The skill's remedy is to distinguish "no records" from "could not fetch" and to surface the second, rather than return an empty result:

```
Work orders: unavailable — ServiceTrade returned an auth error. This is a
connector problem, not an empty queue.
```